**API credits in Claude Code for subscribers**

API credits are an option Claude Code presents to Pro, Max, and Ultra subscribers for continuing usage. If the subscriber chooses them, that usage is billed at standard API rates, which are distinct from Pro, Max, and Ultra plan pricing. A subscriber who wants to remain strictly within the plan allocation declines the API credit option when it appears and lets the usage period reset before continuing in Claude Code.